**Which file ID does Delete file want in the new projects experience?**

*I stored attachment IDs last week. Can I reuse them to remove one attachment via the Compliance API?*

Only if they are still current. Delete file removes an attachment of a Claude Enterprise project in the new projects experience when you give it the file's current ID. Every save assigns a new ID, and the old one then returns 404 even though the file exists, so call List project attachments again first. Export the file before deleting if you must keep it. After a successful call, the API stops returning the file and the stored content is then erased. Some content can remain: the file that a user originally uploaded can survive deletion of the project's copy.